**Where a new tool result goes when `messages` ends with a `user` message**

Each message in the Claude API can contain just one result for a given call. The limit matters when an async tool call produces a result while the previously sent `user` message is still last. With no block for that call in the message, simply add the result, whether running or final. Everything else stays, even an answer to a `wait` call, since it records how the wait ended. This situation follows an omitted response, such as an empty one or one that `max_tokens` truncated mid tool call.